**The Design stage in the AI-native SDLC**

Design, as Claude Academy's AI-native SDLC playbook describes it, compresses requirements and design into one working session with an agent. Standards encoded as skills guide that session, and Git provides the versioning. The traditional software development lifecycle (SDLC) splits the same work between two roles: analysts write a spec, and designers then parse it.